To stop approving each mailbox search on a device, a Claude for Outlook user can press a button on the approval card or flip a switch in Settings, and both control one setting. Enabling it also lets Claude look at up to five emails involving or mentioning whoever sent the open message, reading their subject, sender, date, and a short preview. If the user wrote the open message, its first recipient other than the user is looked up instead. Disabling it halts the lookups, and Claude asks again. The button and the switch are both labeled "Always allow mailbox search".